**The `email_archived` event**

`email_archived` is the listener event raised when an email is archived in the email-agent demo of `anthropics/claude-agent-sdk-demos`. Handlers for it, written in TypeScript, take an `Email` object and a `ListenerContext`. The example `track_archived` logs important emails that get archived: it notifies at low priority, and only when `email.from` includes "important-sender.com".

```typescript
export async function handler(email: Email, context: ListenerContext): Promise<void> {
  // Log important emails that get archived
  if (!email.from.includes("important-sender.com")) return;

  await context.notify(`Archived important email: ${email.subject}`, {
    priority: "low"
  });
}
```